An observatory's developer is linking Claude to telescope-booking tools, and the campus web gateway decrypts outgoing HTTPS. The network team's ticket offers two checkboxes, "bypass" and "inspect", and asks which one to tick.

MCP tunnels in Claude Enterprise support both choices when a forward proxy intercepts TLS. One option exempts the tunnel client (`tunnel-client`) from interception by excluding `elm.relay.anthropic.com` and `maple.relay.anthropic.com`, applied only to the tunnel stack's egress addresses. The other option inspects all connections.

Full inspection has a security cost. The forward proxy can then read both tokens, the connect token and the setup token, and it can send its own requests to the observatory's MCP servers. Ticking "inspect" therefore gives the gateway access to the booking tools. Either way, the developer also asks the team to keep the `Authorization` header out of the proxy's logs.